**Our company has two Claude Console organizations. Which one do I use to disable URL-loaded images and PDFs for our self-hosted Claude Managed Agents server, and will it affect only that server?**

Use the organization that your server's Developer API key belongs to. An organization admin makes the change there, in the Claude Console, by turning off images and PDFs by URL.

The effect is wider than one server. The setting applies to every application in that organization, so find out whether any other application there sends images or PDFs by URL before the admin changes it. This switch matters because the self-hosted server's own web and MCP settings don't cover content sent by URL: the Claude API can load it from any site, even with web tools off.